Priya, a backend developer, studies Claude Academy lessons with a notebook beside her. She sketches dense paragraphs as boxes and arrows, writes her own flashcards, and still wonders whether she has really understood the material.

Claude Academy has a feature for each of these habits. Visualize turns a passage in a lesson into a diagram. Quiz me tests her on a passage in a lesson. For either one, she selects the text and clicks "Visualize" or "Quiz me" in the toolbar that appears. Knowledge checks address the lingering doubt: she chats with Claude and gets feedback on her understanding.

Because she signs in through her employer's Enterprise organization, she needs an eligible seat, and the Claude in Academy setting must be on. Team plans work the same way.